How much thinking a level such as `high` produces depends on which model receives the request, so results tuned elsewhere may not transfer to Claude Opus 5.6. A practical test takes tasks from your own application, runs them at several levels, and records latency, cost, and quality for each one. The first level to try is `medium`. The setting being varied is effort, which the Messages API exposes as `output_config.effort`.